**We set our Claude Tag Slack channel to `mention_only` and want the default back. I just send null for the reply mode, like the other settings, don't I?**

No, null does not work here. A reply mode, which controls how Claude takes part in a channel, can be changed once it is stored but can never be cleared. Null sent to a channel that stores a `reply_mode` is refused, and null sent to a channel that stores none changes nothing.

To get Claude's default behavior, send `automatic`. In the Anthropic Terraform provider, that means choosing the `automatic` option of `settings.reply_mode` on the `anthropic_beta_claude_tag_slack_channel` resource. Deleting the attribute from the configuration would leave `mention_only` in place, because `reply_mode` keeps its current value when `settings` leaves it out.